Claude Code v2.1.337 is the cutoff for how nested sessions are saved. Before v2.1.337, Claude Code didn't save an interactive session that you started inside another session. In current versions, the related notice, `Transcript saving is off — inherited CLAUDE_CODE_CHILD_SESSION marker`, can appear when the outer session has saving turned off, as a `claude -p --no-session-persistence` run does.